**Staying on an older Bedrock SDK because a model needs it**

Some Claude models on Amazon Bedrock's `bedrock-runtime` need an earlier SDK version, which is why you should confirm the list of those models ahead of any upgrade. If that keeps you on an older release, attribution to end customers becomes manual work: requests are tied to a user profile only when your own code adds the profile's ID. The client affected is `AnthropicBedrock`, whose latest version handles the user profile ID itself.